The Grafana Cloud plugin for Claude lists tools for incidents and for on-call work. Among the incident tools are `create_incident`, `get_incident`, and `add_activity_to_incident`. Among the on-call tools are `get_current_oncall_users` and `get_oncall_shift`. All five appear in the tool list of the plugin's Claude marketplace listing, which names investigating incidents as one of the plugin's uses.